**Logging specification: what to record when the Claude Messages API returns 429**

A log line holding only the status code and error type can't identify which limit was hit. Rate limit errors and ramp limit errors both arrive as 429 with type `rate_limit_error`. (A ramp limit restricts how fast token usage on a model may grow.) Each 429 record therefore stores these fields.

| Field | Why it is kept |
| --- | --- |
| `error.details.error_code` | On the Messages API, the value `ramp_limit_exceeded` marks a ramp limit. |
| Error message text | For a ramp limit it usually gives the current ramp limit, the step by which usage may grow each minute, and the rate limit. |
| `retry-after` header | It gives the wait in seconds. A 429 for exceeding a fast mode rate limit includes it. |
| `anthropic-fast-*` headers | They track usage against the limits for fast mode, meaning requests sent with `speed: "fast"`. |

This Python function works on an already parsed JSON body:

```python
def is_ramp_limit(body: dict) -> bool:
    details = body.get("error", {}).get("details") or {}
    return details.get("error_code") == "ramp_limit_exceeded"
```

Token metrics from successful requests feed two separate series per model, since ramp limits treat input and output independently. The input series sums `input_tokens` and `cache_creation_input_tokens` and omits `cache_read_input_tokens`: uncached input and cache writes count toward a ramp limit, and cache reads don't. The input tokens per minute rate limit counts input the same way.

Dashboards for fast mode link to the Rate limits page of the Claude Console (`platform.claude.com/spending/rate-limits`), where the limits themselves are shown.